**Telling Claude how to authenticate without hardcoding secrets**

A plugin that connects @claude to a SaaS service has to explain how Claude should authenticate and make API calls, yet the credentials themselves may not be written into that explanation. The author refers to them as environment variables instead, since hardcoding is never allowed. The file that carries these instructions is the plugin's `SKILL.md`, and the rule is part of the contributing guidelines for the GitHub repository anthropics/claude-tag-plugins.